Claude Code detects when a Claude deployment in Microsoft Foundry is hosted on Azure and adapts its feature set automatically. Azure hosting has limits of two kinds. Unsupported features such as code execution or the Files API produce a `400 Bad Request`. Images from MCP tools are treated differently: the deployment replaces them with text and returns no error at all.